**Does the `https://` prefix matter in the federation audience when installing the MCP tunnels Helm chart for Claude Platform? Seems cosmetic.**

It matters. The chart's audience has to match the audience on your federation rule, the rule through which the setup component exchanges its OIDC JWT for access to the Tunnels API. Out of the box the chart uses `api.anthropic.com`, with no scheme. A rule whose audience is `https://api.anthropic.com` doesn't match that default, and the mismatch is a known tunnel-specific cause of setup authentication failures. Set the chart's `api.wif.audience` to `https://api.anthropic.com` in that case so that the two values are the same. MCP tunnels are in research preview on Claude Platform.